Before launching a used-piano appraisal service, its developer has to decide which websites three agents may visit: a lead, an auction-price helper and a serial-number helper. The first draft gives each agent only the sites it personally needs, which leaves the lead with a short list of its own.

Claude Managed Agents (beta) calls for a different layout. The lead is the coordinator of a multiagent session, and web domain lists are layered: for a roster agent's `web_search` and `web_fetch` calls, the effective allow-list is the intersection of its own `allowed_domains`, those of every agent that called it, and the coordinator's current list.

Each helper's list should therefore be a subset of the coordinator's. Put the auction sites and the manufacturer sites in the coordinator's `allowed_domains`, then give each helper its own slice. A helper whose list is disjoint from the coordinator's keeps the tool, but every call fails with `url_not_allowed`.